**`--transform` on list commands: once per item**

`--transform` is applied to each item of an `ant` list command individually, so the GJSON path describes a single item and not the pagination envelope that wraps the items in the Claude API response.

```bash
ant beta:agents list --transform "{id,name,model}" --format jsonl
```

Every agent (a beta resource) yields one JSON line containing just `id`, `name` and `model`. The exception is `--format raw`, under which the expression runs against the envelope instead.